For a parking-garage availability agent, a developer plans to issue a certificate that names one hostname, as she does for ordinary web servers. The certificate will secure Claude's traffic to her in-cluster MCP servers.

A manually provisioned MCP tunnel on Claude Platform (research preview) needs a wildcard. The tunnel's proxy listens on plain WebSocket, and inner TLS is carried inside that stream using the server certificate she generates. The certificate's subject alternative name (SAN) must include `*.<tunnel-domain>`. With `TUNNEL_DOMAIN` exported as the domain from the Claude Console, the extension file is:

```bash
cat > data/tls.ext <<EOF
subjectAltName = DNS:${TUNNEL_DOMAIN},DNS:*.${TUNNEL_DOMAIN}
authorityKeyIdentifier = keyid,issuer
extendedKeyUsage = serverAuth
EOF
```

The first line lists both the bare domain and the wildcard. She passes the file to `openssl x509 -req` with `-extfile data/tls.ext` when her CA signs the certificate.